The "Permissions denied or missing streams" entry in the Zoom plugin's Probe SDK troubleshooting guide, in Anthropic's knowledge-work-plugins repository, covers two symptoms: a permission request that returns an error, and no stream returned for diagnostics. Its checks start with the page's context, which should be HTTPS/secure and not insecure; `http://`, mixed content and a blocked iframe permissions policy are the insecure cases it names. The remaining checks are that the browser has granted camera and microphone permissions and that no other app has locked the device.